**Decision Guide: Do You Need to Authenticate with the DataCamp Plugin for Claude?**

The DataCamp plugin in the Claude marketplace separates its features by whether the user has signed in. The task at hand decides which side applies.

**Are you looking for learning material?** No sign-in is required. The plugin's listing says an AI assistant gets direct access to DataCamp's full catalog of courses, tutorials, projects, and exercises. Keyword search, lookup of any course or exercise by ID, and on-demand summaries are all available this way.

**Are you managing groups or members?** Authenticate first, because team admin is unlocked only by authentication. The listed tools named for teams and membership include `create_team`, `delete_team`, `add_team_member`, `get_group`, and `create_invite_link`. Two more are a pair named for waitlist decisions: `approve_waitlist_entry` and `deny_waitlist_entry`.

**Are you managing assignments?** Assignments are also part of team admin, so authentication applies here too. The listed group assignment tools include `create_group_assignment`, `add_member_to_group_assignment`, `archive_group_assignment`, and `delete_group_assignment`. Archiving and deleting appear as two separate tools.

**Do you want to see how learning is going across your organization?** Sign in for this as well. Authenticated users can run live reporting on three things, namely progress, engagement, and adoption, which the listing presents as a way to track how learning is landing.

A person who only wants a summary of a course can therefore start without signing in, while a person who wants to add a member to an assignment or check adoption must authenticate.